A connector that was added in Claude may not be visible at first glance in Claude Code's list. For Synapse.org, the biomedical data connector from Sage Bionetworks, the place to look is the list's claude.ai section, and if the entry is missing, the option Show unused connectors at the bottom of that section is the one to select. The list itself is opened by running `/mcp`.